In July, a bicycle repair shop owner looks at his tax estimate and sees a profit figure twice as large as what his books show. He wants to know which number is real.

The tax-season-organizer skill in Anthropic's Small Business plugin separates two figures. YTD net profit is what the books show from January 1 through the end of the last completed quarter, and it is a fact. Annualized net profit projects that across the full year and is only ever an estimate:

```
annualized_net = YTD_net ÷ months_elapsed × 12
```

The skill warns that mixing them up is the easiest way to hand an owner a wrong figure, so Claude is told to show both, always labeled:

```
YTD net profit (Jan 1 – Jun 30):   USD 64,000   actual, from the books
Annualized net profit:            USD 128,000   projected, YTD ÷ 6 months × 12
```